A subtitle-timing service found a Python worker still stuck on one request the next morning, despite `httpx.Timeout(120)`. The worker polls Claude Managed Agents session events over raw HTTP.

That setting, like `timeout=(5, 60)` in `requests`, is a per-chunk read timeout: every arriving byte resets it. Heartbeats, a wedged chunked-encoding body or a misbehaving proxy can trickle bytes and block the call indefinitely. Neither library has a built-in total wall-clock timeout.

Track `time.monotonic()` at the loop level and cancel any request that overruns. With async httpx, wrap the call in `asyncio.wait_for()`:

```python
deadline = time.monotonic() + 600
while time.monotonic() < deadline:
    # fetch_events: your own async httpx GET
    events = await asyncio.wait_for(fetch_events(), 120)
```

A watchdog thread is the other option. Better still, use `client.beta.sessions.events.list()` or `client.beta.sessions.events.stream()`, which handle timeout and retry sanely.